**Q: New to this. We installed our Claude Enterprise MCP tunnel with the setup token option. Which certificate dates should I be watching?**

Watch two, and look for them in different places. The first belongs to the certificate authority (CA) that setup created. Its expiry date is on the tunnel's page in claude.ai, and you must replace that CA before the date arrives.

The second belongs to the server certificate. Its expiry date is in your install of the tunnel stack, and your job is to check that the daily renewal runs. That renewal signs a new certificate with the install's CA when 30 days or less remain.

Renewal doesn't check the CA's expiry date, so keep a separate reminder for the CA. The connect token needs its own reminder as well, and its date is on the tunnel's page.